**System message breakpoint in Claude's multi-turn caching pattern (Python SDK)**

The system message breakpoint is a `cache_control` marker on the `system` text block, used together with the marker on the final message in a Claude Messages API conversation. More than 5 minutes without use can evict the system message from the prompt cache. With this breakpoint in place, the following request adds it back.

```python
client = anthropic.Anthropic()

response = client.messages.create(
    model="claude-opus-5-6",
    max_tokens=1024,
    system=[
        {
            "type": "text",
            "text": "...long system prompt",
            "cache_control": {"type": "ephemeral"},
        }
    ],
    messages=[
        # ...conversation so far
        {
            "role": "user",
            "content": [
                {
                    "type": "text",
                    "text": "What should I cook tonight?",
                    "cache_control": {"type": "ephemeral"},
                }
            ],
        },
    ],
)
```